**Reading spend for dates before December 18, 2026**

An administrator reviewing a period that ends before December 18, 2026 won't find plugin activity in the Claude Science spend figure, even if Claude used the plugin's tools or skills in chats during that time. Any use of the Claude Science plugin in Claude prior to that date belongs to Chat or Cowork spend.